Older flagged chats fail and newer ones load: that is the pattern a developer spots in an airline baggage-help bot on Claude Models on Google Cloud (Anthropic managed). The failures are persistent 404s.

On that platform and on Claude Platform on AWS, the possible causes of a lasting 404 on a Safety Cases API message read (a request to read a flagged message) include these:

- The message expired or is no longer flagged.
- None of your Safety Cases lists it.
- It was sent with a user profile.
- It was sent before the workspace started using its safety data bucket.
- It was sent before message reads became available on your platform.
- It has no stored copy.

His pattern points to the time-related causes, so he compares send dates. His code should also expect that reading a message with no stored copy can return either a 404 or no content.